PwC's Claude Code training simulates a day in the life of three key tasks that the firm does often. The first is responding to proposals. The second is producing functional and technical specs for the things the firm is going to build. The third is building applications or mobile applications. Partner Ussama Baggili listed the tasks in that order in his Q&A with Anthropic.